Codename goose began at Block as an AI coding assistant. Bradley Axen, Block's Principal Data and Machine Learning Engineer, said it "started as a simple tool to help my team write better code" and began as a basic feedback loop, before Block realized its potential extended far beyond software development. In Anthropic's case study, Axen said that "90% of my lines of code are now written by goose," partly because he wants to use the tools he builds and partly because the tool had become that effective.